**Why a request with mixed search result citations fails**

An error comes back from the Claude API when a request enables citations on some of its search results (retrieved documents sent as `search_result` blocks) but not on the rest. A search result without citations enabled is also never cited by Claude. The fix is to put `"citations": {"enabled": True}` on each block, as in this Python example:

```python
{
    "type": "search_result",
    "source": "help.example.com/returns",
    "title": "How to return an item",
    "content": [
        {"type": "text", "text": "Start a return from the Orders page. Returns are free."}
    ],
    "citations": {"enabled": True},
}
```